Claude Tag (@Claude in Slack) keeps notes that it rereads at the start of every conversation. There are two kinds: one set for each channel and one shared set for the whole workspace. The `oncall-init` setup skill of the claude-tag-oncall plugin saves into the shared set. As a result, every channel starts from what setup recorded, including incident channels that are created later.